**Doesn't `cmek_not_ruled_out` prove that our organization has a customer-managed key switched on?**

It doesn't. The Claude Tag API (beta, Claude Enterprise only) returns `400` `cmek_not_ruled_out` on a request that adds to a Bundle in more than one situation.

An organization that is only approved for a customer-managed encryption key (CMEK), or whose setup keeps Anthropic from ruling out such a key, gets this code on adds. Its remove-only requests are still allowed.

An organization that really uses CMEK may get the same code, but there it is one of three possible answers to an add. The other two are `400` `cmek_operation_unsupported` and `403` `compliance_configuration_restricted`. Remove-only requests from that organization can return `403`. The code alone won't tell you which case applies.